Every month Priya, who runs a small catering business, takes a screenshot of her bank statement to record what she paid for Claude Pro. At tax time she wants real documents and has thousands of unsorted emails.

The documents are already in her mail. After each charge on a Claude Pro, Max, or Ultra plan purchased on the web, Anthropic automatically emails the invoice to the billing email address. Past invoices turn up with a search for their subject line:

```
Your receipt from Anthropic
```

Priya should run that search in the inbox of her billing email address, since that is where the invoices are sent. This applies because she subscribed on the web. People who subscribed through Claude for iOS or Claude for Android are billed by the Apple App Store or Google Play and find receipts in their app store account.